A bike-shop chain asks the maker of its repair-estimate assistant to help set a $49.50 monthly ceiling, wants to know how high it could go in summer, and reports that a change made seconds ago "did nothing."

The assistant uses Linked billing, the beta Claude Platform feature that bills an app's usage to the customer's Claude organization, and the ceiling is the app's spend cap. The Claude Console takes whole dollars, so the chain has to pick an amount such as $49 or $50. Once the app is live, there is no practical maximum; until then, other rules apply to caps. The smallest cap is $0 USD, which refuses every request. As for the change that seemed ignored, a change to the cap takes about a minute to apply, so the chain should wait that long before retrying.